For three months before race day, a city marathon's organizers have timing contractors in the #course channel as Slack guests. They want Claude to stay useful for course questions during that time, working only from what was attached to that channel.

Claude Tag has a guest policy between answering fully and staying silent. Under `channel_only`, shown as **Channel only** in claude.ai, Claude answers while a guest is in the channel, with only the Bundles attached to the channel itself. The limit covers everyone there, organizers as well as contractors.

Through the Claude Tag API (beta, Claude Enterprise organizations only), the developer sends it in the `settings` object of Update Slack Channel:

```json
{"settings": {"guest_policy": {"type": "channel_only"}}}
```

The request returns `400` if `channel_only` isn't available to the organization. Because a refused value means that no setting in that request is stored, the code should check for this error.